**Q: I'm building a transcript viewer for our Claude Managed Agents sessions from OpenTelemetry data. I assumed one session equals one trace, but filtering by trace ID gives me only part of the conversation. What am I doing wrong?**

The assumption is the problem: a single Managed Agents session can have its spans in more than one trace, so a trace ID is the wrong key. Spans in a session carry two session attributes instead. `anthropic.session.id` holds the session ID, and `gen_ai.conversation.id` holds the ID of the session thread that the span belongs to. To assemble a transcript or any other view of the whole session, collect the spans across traces and group them by these two IDs.